Reply.io MCP for Claude, also called Reply MCP, is a plugin listed in the Claude marketplace. It connects a user's Reply.io account to Claude so that outreach can be run without opening the Reply.io dashboard. Its listing names four headline uses: building sequences, managing contacts, approving drafts from Jason AI SDR, and tracking performance.